Lucia manages a vegan bakery chain and wants to know who already makes short videos about plant-based desserts. Checking three video platforms by hand would take her a week.

The find-creators skill in Hermoso Creators & Affiliates, a Claude marketplace plugin, does this search. According to the plugin's listing, it finds creators for a brand by searching organic TikTok, Instagram Reels and YouTube for a niche, which in Lucia's case is vegan baking. It then lists the creators who post about that niche in alphabetical order, each with public counts such as the number of posts found. The listing adds that creators appear with no rating, so Lucia compares the counts herself and decides who goes on her shortlist.